Andrew McNamara, Vice-President & Head of Machine Learning at Shopify, commented on using Claude on Google Cloud for Sidekick, Shopify's AI-enabled commerce assistant. In Anthropic's Shopify case study he said: "The reasoning capabilities are great and the trade-off between latency and quality is the perfect sweet spot for us." The case study names Claude Sonnet 4.5 as the model Sidekick used at that time.